**Q: Honestly nervous here. If I connect my email and payment accounts to Claude's Small Business plugin, could it fire off a message or pay a vendor on its own?**

It won't. The skills in the Small Business plugin, which are its task-specific instruction sets, only draft, propose and stage work. Nothing sends, posts or pays until you approve it. The `/pay-the-bills` skill, for example, codes your bills, checks that you have the cash and lines up the payment run for your OK. Likewise, `proposal-builder` sends a proposal for signature once you approve. Read what Claude has staged before you give that approval.